**`data/tls.crt` and its names on a Docker Compose MCP tunnel host**

`data/tls.crt` is the server certificate file that you inspect on a Docker Compose host of a Claude Enterprise MCP tunnel. From the install's deployment directory, print the names in it:

```bash
sudo openssl x509 -in data/tls.crt -noout -ext subjectAltName
```

When you correct the tunnel's domain or ID and the certificate is your own, run this on each host and compare the output with the correct domain. It is done in addition to the certificate check and doesn't replace it. Research preview tunnels follow this procedure only from release 3.0.0.